**Prove your domain can stop with a message**

**Prove your domain** normally supplies a DNS TXT record for a Linked billing app in the Claude Console. Sometimes it displays a message in the record's place. One example says that the organization already has 20 domain names. Whatever the message reports has to be resolved before you can continue, and [Anthropic support](https://support.claude.com/en/articles/9015913-how-to-get-support) can help with it. Linked billing belongs to Claude Platform OAuth, a beta service.